# Who decides on a retry: server, SDK, or application?

Three parties shape what happens after a Claude API request fails in the Anthropic Java SDK. A retry is an automatic resend of the same request, and each party controls a different part of it.

**The SDK supplies the baseline.** Its built-in list of retryable failures covers connection errors, timeouts, 408 Request Timeout, 409 Conflict, 429 Too Many Requests, and 5xx server errors. Left unconfigured, it resends such a request at most twice, which makes three attempts counting the original.

**The server can overrule the status code.** A response may carry an `x-should-retry` header whose value is `true` or `false`. Whenever that header is there, the SDK obeys it and sets the status aside. A 5xx response marked `x-should-retry: false` is therefore not resent, even though 5xx appears on the built-in list.

**The server can also set the pace.** The `retry-after` header tells the SDK how long to pause before the next attempt. Without it, the SDK uses a short exponential backoff, meaning brief pauses that grow from one attempt to the next.

**The application sets the ceiling.** The number of retries is a client setting named `maxRetries`:

```java
import com.anthropic.client.AnthropicClient;
import com.anthropic.client.okhttp.AnthropicOkHttpClient;

AnthropicClient client = AnthropicOkHttpClient.builder()
    .fromEnv()
    .maxRetries(4)
    .build();
```

Here the value 4 takes the place of the default of two.

| Question | Answered by |
|---|---|
| Is this failure worth retrying? | `x-should-retry` if present, else the status or error type |
| How long is the pause? | `retry-after` if present, else short exponential backoff |
| How many retries at most? | `maxRetries`, default two |